**Q: When the trademark clearance skill in claude-for-legal turns up a similar mark, what details does it write down?**

Anthropic's `/ip-legal:clearance` skill, a first-pass trademark triage in the claude-for-legal repository, instructs Claude to capture six items for every similar mark, whether a search found it or the user supplied it:

1. The mark itself, in exact characters with any stylization.
2. Where it came from: a TESS registration number, Madrid designation, state registry, case citation, domain or social handle, whichever applies.
3. The classes and the goods-services description from the register.
4. The owner.
5. The status: registered, pending, abandoned or cancelled.
6. The first-use date, if one is available.

These entries identify potentially confusingly similar prior marks. Deciding whether confusion is likely remains the attorney's call.